**Incident review: one new MCP port stopped a self-hosted Claude Managed Agents server**

*Summary.* A team running the Docker Compose stack wanted the server to connect to a second port on its MCP host. The server did not come back after the edit to `compose.config.yaml`.

*The edit.*

```yaml
mcp:
  allowed_hostnames:
    - tools.example.com
    - tools.example.com:9443
egress:
  allowed_hostnames:
    - tools.example.com:9443
```

*What happened.* `docker compose restart cma-server` succeeded, which it does even when the server can't start. `docker compose ps cma-server` never showed `healthy`.

*Cause 1.* The host appeared in `mcp.allowed_hostnames` both alone and as `host:port`, and the server doesn't start in that case. The bare hostname already allowed every port. To allow chosen ports instead, the list needs one `host:port` entry for each port and no bare entry.

*Cause 2.* `egress.allowed_hostnames` was set without `egress.gateway_enabled: true`. The server doesn't start when any other egress setting, `egress.swap_header_names` included, is present without that switch.

*The misunderstanding.* The author believed that an MCP host belongs in both lists. They control different traffic. `mcp.allowed_hostnames` names the MCP servers that the server itself can connect to, and it connects to none when the setting is absent. `egress.allowed_hostnames` names the public hosts that sandboxes can reach through the egress gateway. Both match exact hostnames, and neither has a default.

*Fix.* The team deleted the `:9443` entry and the whole `egress` block. `egress.gateway_enabled` stayed at its default of `false`. The consequence is that this server doesn't work with the gateway and doesn't accept vault credentials of type `environment_variable`, which the team doesn't use.

*Follow-up.* If the host moves to a private address, it must also be named in `mcp.private_hostnames`, which only the settings file can set.